**Q: My request to the Claude API has to include the text of a long prompt file. In shell scripts I've been splicing that file into a JSON string by hand. Does the Anthropic CLI make this any nicer?**

It does. With `ant`, the Anthropic CLI, you don't hand-write the JSON body that `curl` would need. The CLI builds the request body for you, either from typed flags on the command line or from YAML that you supply on stdin. For the prompt file, use the `@path` form: an `@` followed by the file's path tells `ant` to inline that file's contents. This works inside bodies passed on stdin and inside structured flag values, so the long text can stay in its own file.